If the slowest tool in an application is a test run that takes 4 minutes, the application should be willing to wait longer than 4 minutes for results after Claude ends its turn, but not forever. When the chosen time has passed, it ends the calls that are still marked `"running"` early, which is done with a `failed` result. This application-defined time limit is part of using async tools on the Claude Messages API, where the waiting happens on the application's side.